**Remote MCP servers in plugins (Chat, Claude Desktop on 3P)**

A remote MCP server bundled in a plugin is usable by Claude in Chat in Claude Desktop on third-party (3P). This holds for two kinds of plugin, marketplace plugins and user-added plugins, and only in a conversation that loads the plugin. If the bundled server requires OAuth sign-in, the user signs in first, before Claude can use it.